**Allowing or blocking Claude Code marketplaces by host or by path**

An administrator may want one rule for all plugin marketplaces on a matching host, or all local ones at a matching path. Claude Code supports both in `strictKnownMarketplaces`, where a match allows, and `blockedMarketplaces`, where a match blocks. Host matching covers `github`, `git`, and `url` marketplace sources and uses the `hostPattern` type. Matching on `path` covers `file` and `directory` sources and uses the `pathPattern` type. Each type has a single field that shares its name, and neither loads in `extraKnownMarketplaces`.